A senior partner is about to sign a memo on a high-stakes question. She wants drafting and research help that rests on established legal materials and on the firm's own files, with results she can check.

The Thomson Reuters MCP connector, a link between Claude and an outside legal system, connects Claude to CoCounsel Legal. Anthropic's article "Claude for the legal industry" lists it under fiduciary-grade workflows and describes CoCounsel Legal as a fiduciary-grade system for end-to-end drafting, research, review and validation across all major practice areas. In that description, it serves as an AI assistant for high-stakes legal work.

The grounding is what speaks to the partner's concern. The article says CoCounsel Legal is grounded in Westlaw primary law, Practical Law guidance, KeyCite and the user's own documents, with transparent and verifiable outputs.